The Console has just rejected the bucket that a glassware exporter prepared for its internal translation-draft tool, and the cloud admin offers to spin up a replacement in a few minutes.

For Enterprise Frontier Safeguards (EFS, in beta) on Claude Models on Google Cloud (Anthropic managed), the next move is a message to the Anthropic account team. When the Claude Console refuses a bucket during storage selection, contact the team before connecting another bucket.

A second problem at the same step has a similar answer. EFS setup expects the bucket under both **Sealed Safety Data storage** and **Safety Case and Transcript storage**. If the Console doesn't show **Safety Case and Transcript storage** at all, contact the account team before saving the workspace's settings.